# A label rule that never matches

A consulting firm wants to stop documents with one particular Purview classification from being uploaded to Claude. Its engineer stored the identifier in uppercase with curly braces, and the comparison fails every time.

The rule runs on the firm's Inference hooks server, which returns allow or deny verdicts for a Claude Enterprise organization. File frames from file checks (beta) list labels under `file.sensitivity_labels.labels` when `type` is `found`. A MIP label looks like this:

```json
{
  "type": "mip",
  "label_id": "33333333-3333-3333-3333-333333333333",
  "entra_tenant_id": "44444444-4444-4444-4444-444444444444"
}
```

`"mip"` stands for Microsoft Purview Information Protection. `label_id` is the label's GUID, lowercase and without braces, so the stored value needs that form. `entra_tenant_id` is the GUID of the tenant that the label names, written the same way. It is `null` when the label doesn't name exactly one tenant as a GUID, and code that compares tenants has to handle that case.